**Q: Before I paste repair commands for a Claude Enterprise MCP tunnel, what do they assume about my environment? We named our install `billing-tunnel`.**

Unless a step says otherwise, the defaults are:

- **Helm:** the values file is `values.yaml` and the name is `mcp-tunnel`.
- **Docker Compose:** commands run in the install's deployment directory.
- **Argo CD or `kubectl apply`, Kustomize included:** use the Helm instructions wherever your tool has none of its own.

Since your install has another name, put it in place of `mcp-tunnel` in every step and command, including those on linked pages. On Helm, the history check

```bash
helm history mcp-tunnel -n mcp-tunnel
```

becomes

```bash
helm history billing-tunnel -n billing-tunnel
```